The database behind a radio station's playlist assistant has two roles, user and assistant, and nothing else. During a show, the app appends `role: "system"` messages to Claude Fable 5.1 announcing schedule changes. After a reload those messages are either missing or regenerated with fresh wording.

Preserved thinking on the Claude API verifies that the conversation before a replayed thinking block is unchanged, and mid-conversation system messages are part of it. Re-rendering one in place is `system_block_rerendered`; dropping several, which also happens when a sub-agent transcript is replayed without them, is `system_blocks_stripped`. The request-comparison script `prefix_diff.py` shows `messages[i] (system) changed` or `removed`.

The station's store needs room for the system role. Save each such message alongside the transcript and send it back word for word.